Switching off a remote Model Context Protocol (MCP) server's tools in a Claude Messages API request is written differently depending on the version of the beta MCP connector. Under the deprecated `mcp-client-2025-04-04` header, the server definition carried `"tool_configuration": {"enabled": false}`. From the migration to `mcp-client-2025-11-20`, the same boolean moves to the server's `mcp_toolset` object in the `tools` array and reads `"default_config": {"enabled": false}`. The replacement for `tool_configuration.enabled` is therefore `default_config.enabled`.